**Unrecognized claims in a workload authorization grant**

Unrecognized claims in a Claude Managed Agents workload authorization grant should be ignored by the authorization server. The grant is a short-lived JWT that Anthropic sends to an OAuth token endpoint to identify an agent and its organization. Its defined claims include `iss`, `sub`, `aud`, `tenant`, `workspace`, `agent_id` and `platform`. If the payload holds a claim your server doesn't know, skip it and continue verification. Workload authorization grants are in beta and available by request.